`/commercial-legal:customize`, a skill in the commercial-legal plugin of Anthropic's claude-for-legal repository, instructs Claude to watch for edits that would make the team's practice profile internally inconsistent. Claude is to flag the tension and ask the user which setting they want. The skill offers two examples: a risk posture of aggressive alongside the rule "every redline needs GC approval", and a "sales-side" orientation alongside a purchasing-side playbook position.